A document-search vendor wrote a small script to collect possible-misuse reports, following instructions meant for Claude Platform. The script looks for an organization ID in bucket paths and keeps only IDs that begin with `rvc_`. Pointed at the vendor's Google Cloud bucket, it finds nothing.

Those reports are Safety Cases, produced under Enterprise Frontier Safeguards (EFS, in beta) when automated review finds possible misuse. Claude Models on Google Cloud (Google managed) handles them differently in three ways:

* Paths contain no organization ID. Cases arrive in `gs://YOUR_BUCKET/review-cases/`, and responses go to `gs://YOUR_BUCKET/review-responses/CASE_ID.json`.
* A Safety Case's ID is a UUID, and it doesn't start with `rvc_`.
* The Safety Cases API isn't available.

The developer should remove the organization segment from the paths and drop the prefix filter. With no API to call, the script reads cases from the bucket and writes responses to it.